Which page supports a given sentence in Claude's answer? With the web search tool on the Claude Messages API, the cited `text` block tells you, and there is no option to turn on because citations are always enabled. You get a link (`url`), a page name (`title`) and a snippet limited to 150 characters (`cited_text`), none of which count as input or output tokens. An `encrypted_index` accompanies them and must be sent back on later turns. Together these fields form an object in the block's `citations` array with this type:

```json
{"type": "web_search_result_location"}
```